`/team-onboarding` is a Claude Code command whose team sharing offer was narrowed in version 2.1.333. The change concerns Team and Enterprise plans. On those plans, the command offers team sharing only when the session is on the user's claude.ai login, and it does not make the offer in other sessions.